Exercising the chat, file, project, and session endpoints of the Compliance API with a Compliance Access Key, and the Activity Feed with an Admin API key, calls for two organizations under one parent. One is a Claude Console organization and the other is a Claude Enterprise sandbox organization. Together they cover every endpoint. There is no separate enablement path for testing, since production and test organizations are enabled identically.